**Model list in Claude Desktop's Vertex AI configuration**

Model list is where you add models, under Models, when configuring Claude Desktop by hand with Vertex AI (Google Cloud's Agent Platform, Google managed) as the inference provider. Add at least one entry. Each entry uses the publisher model ID of a model you enabled in the project's Model Garden, the part of the Google Cloud console where each model has its own card.